The producer of a history podcast knows exactly how episode show notes should sound, but she doesn't write code. She emails wording changes to the show's developer, who pastes them into a script, runs it against Claude Sonnet 5.6 (`claude-sonnet-5-6`) and emails the result back. A single round takes most of a day.

The Claude Console shortens that loop. It lives at platform.claude.com, and it lets a developer craft prompts and test them directly in a web browser. Since the work happens on a web page, the two can sit at one screen or share it on a call.

The developer opens https://platform.claude.com/, writes the show-notes prompt with a sample transcript, tests it, and edits the wording while the producer reacts to each result. Once she approves a version, he copies that prompt into the script that calls the Claude API.